Printing a token and having it used are separate matters with the `ant` CLI for the Claude API. The output of `ant auth print-credentials --access-token` comes from the named or active profile regardless of the environment's API key. A token loaded into `ANTHROPIC_AUTH_TOKEN` through `--env`, however, loses to a key that is also set, so clear the key first:

```sh
unset ANTHROPIC_API_KEY
set -a; eval "$(ant auth print-credentials --env)"; set +a
python my_script.py
```

The variable that would otherwise win is `ANTHROPIC_API_KEY`.